**Coordinating one query across several indexes**

In a hybrid search system, some component has to send the user's question to each index, gather the separate result lists and turn them into one ranking. The Building with the Claude API course on Claude Academy gives all three jobs to a single coordinator in its multi-index RAG (retrieval-augmented generation) pipeline. The merge step uses reciprocal rank fusion, which combines the ranks that a document earned in each index. The Python class that plays this role is named `Retriever`.